# Common Misreadings of Anthropic's AI Fluency Index

**"The Index shows how AI skills have improved over time."**
It shows a starting point. Originally published February 23, 2026 as an Anthropic Education Report, the AI Fluency Index measured 11 observable behaviors across thousands of Claude.ai conversations to understand how people develop AI collaboration skills. Its role is to be the baseline for tracking how those behaviors evolve as models change.

**"The Index covers everything that counts as AI fluency."**
It covers 11 of 24 defined behaviors, namely those that can be seen directly when people interact with Claude on Claude.ai or Claude Code. Thirteen others happen outside the chat interface and went unmeasured in the February 2026 study. They include honesty about AI's role in one's work and thinking through the consequences of sharing AI-generated output. Anthropic calls these unobservable behaviors arguably among the most consequential.

**"Most users check what Claude tells them."**
Checking facts and claims that matter was the rarest of the 11 behaviors, visible in 8.7% of conversations. The four behaviors ranked just above it were consulting AI on approach before execution (10.1%), questioning AI reasoning that doesn't hold up (15.8%), defining the audience for the output (17.6%) and identifying when AI might be missing context (20.3%).

**"People scrutinize more when Claude builds something for them."**
The data pointed the other way. In conversations that produced artifacts, meaning apps, code, documents or interactive tools, fact-checking was 3.7 percentage points lower than in non-artifact conversations. Identifying missing context was 5.2 points lower, and asking the model to explain its rationale was 3.1 points lower. Anthropic notes that users might be evaluating artifacts in ways it can't observe, such as running the code or testing an app elsewhere.